**Claude apps gateway's example AWS architecture: the front end and compute**

In its example AWS architecture, Claude apps gateway sits behind an internal Application Load Balancer. Claude Code clients connect to that load balancer over HTTPS. The gateway container itself runs in private subnets, either as an Amazon ECS service on AWS Fargate or as an Amazon EKS Deployment. At deploy time, the container image is pulled from an Amazon ECR repository. This layout is a working example for customer-managed infrastructure, not a supported production deployment.